**Keys and buckets seem to be grouped under codes like `us` and `sg`. Which one applies to my request?**

The Google endpoint that receives the request decides it. Google-managed data controls, a beta Claude API feature for Claude on Google Cloud's Agent Platform, set keys and buckets per region:

- `us`: the US multi-region endpoint, plus the regional endpoint of every location whose name begins with `us-`.
- `eu`: the EU multi-region endpoint, plus the regional endpoint of every location whose name begins with `europe-`.
- `sg`: the `asia-southeast1` regional endpoint.
- `global`: the global endpoint, no matter where Google serves the request.

A request sent to the global endpoint therefore counts as `global` even if Google serves it in Europe. Anthropic may add regions, so avoid treating these four codes as a closed list.